**Onboarding memo: how agents get access to authenticated tools in Claude Managed Agents**

Sooner or later you will need an agent to reach a third-party API or run a command-line tool that wants an API key, a token or a service-account credential, with no MCP server involved. Managed Agents gives you two routes.

Check the vault first. For cloud environments, a vault credential of type `environment_variable` is the first-class answer. Self-hosted sandboxes don't support it yet.

The second route is a custom tool that runs on your side. You declare the tool on the agent, and the orchestrator, meaning the process that reads the session's SSE stream, executes each allowed call with its own credentials. Choose it when any of these is true:

- The session runs in a self-hosted sandbox.
- The client program validates the credential's format locally and rejects the placeholder that the agent's shell sees in place of the real secret.
- The secret must never leave your infrastructure.
- The call depends on binaries that live on the host.

Don't think of the second route as being for web APIs only. The same shape wraps the `gh` CLI, local eval scripts, or anything else that needs host-side authentication or host-side binaries.

One shortcut is ruled out: pasting the key into the system prompt or a user message. Prompts and messages are written into the session's event history, `events.list()` returns them, and compaction summaries include them. A key placed there is durably persisted, and it can be read through the API for as long as the session lives.